An incident-triage bot built on the Claude API used to fetch recent alerts and deployment history through tool calls. Its developer switched to prefetching: running those predictable tools before the first model call and putting the results in the first user turn. The call count fell, but on-call engineers say the chat window now stays blank for longer.

Prefetching has two side effects that can explain this. The results add input tokens to the calls that remain, and the first call may now think before producing its first output.

A single average will not show the whole picture. The developer should measure the typical wait and the slow tail, meaning the slowest tasks. Because engineers watch the screen for a response, time to first visible output needs checking too. That third measurement matters whenever someone waits on it.